A parking-app support team keeps a config file that maps each model family to an identifier beginning with `rlg_`, and plans to use those identifiers to adjust workspace caps.

They saved the wrong field. In Claude Platform's Rate Limits API, one Set Workspace Rate Limits request sets or clears a workspace's overrides for one rate limit group:

```
POST /v1/organizations/workspaces/{workspace_id}/rate_limits/{rate_limit_id}
```

`rate_limit_id` is the top-level `id` of the matching entry in the organization endpoint's response. It is not the `rlg_` `id` nested inside `group`. The workspace list endpoint reports the usable value as `rate_limit_id`, for example `rlt_01NwFawrTvAijwqn8AjKVBPS`. These IDs differ among organizations.

Changing two groups takes two requests. A change takes effect within about an hour, and the previous values keep limiting traffic until then. The call needs Admin API credentials and is not available on Claude Platform on AWS.